**Why enforcement entries should avoid variables in Claude Code**

For an MCP allowlist or denylist entry that must enforce policy, write the URL or command literally. Any variable it references takes its value from the shell that launched Claude Code. Project and user settings files can't redefine an allowlist entry by setting that variable, because in v2.1.219 or later the two sides of a match read different environments: the server's configured value comes from the live process environment, while `serverCommand` and `serverUrl` policy entries expand from a pinned environment.